**Porting a per-person cost script in Python**

A museum's IT lead swapped one method call in the monthly chargeback script and found that it no longer reads the person or the amount. The old call was `client.beta.organization.analytics.user_cost_report.list(...)`, a legacy Claude Enterprise report that puts `row.actor` and `row.amount` at the top of each row.

The replacement is the cost endpoint of the beta Usage and Cost Analytics API, which can also split each user's cost by product. The actor, meaning the identity behind the usage, moves to `row.group.actor`. The amount moves to `row.cost.amount`. Check that the actor is not `None` and has `type == "user_actor"` before reading `user_id`.

```python
client = anthropic.Anthropic()

rows = client.beta.organization.analytics.cost.list(
    starting_at="2026-09-01T00:00:00Z",
    ending_at="2026-10-01T00:00:00Z",
    actor_types=["user_actor"],
    group_by=["actor", "product"],
    limit=100,
)

for row in rows:
    actor = row.group.actor
    if actor is not None and actor.type == "user_actor":
        print(f"{actor.user_id} {row.group.product}: {row.cost.amount}")
```